`MeetingStatus` is the Zoom Meeting SDK type passed to `onMeetingStatusChanged` in the `MeetingServiceEventListener` template of the Zoom plugin's Windows reference (Anthropic's knowledge-work-plugins repository). The template has a case for eight values: `MEETING_STATUS_IDLE`, `MEETING_STATUS_CONNECTING`, `MEETING_STATUS_WAITINGFORHOST`, `MEETING_STATUS_INMEETING`, `MEETING_STATUS_DISCONNECTING`, `MEETING_STATUS_RECONNECTING`, `MEETING_STATUS_FAILED` and `MEETING_STATUS_ENDED`. Any value outside that list is logged as unknown, together with the value itself.

```cpp
    default:
        std::cout << "Meeting status: UNKNOWN (" << status << ")" << std::endl;
```